Sending inventory to Amazon, closing a completed month, inviting secondary users, diagnosing unbuyable listings, checking compliance before a listing write and fixing reported listing issues each have a skill of their own in one Claude plugin. In that order, the skills are `fba-inbound-management`, `finance-month-end-closer`, `invite-secondary-users`, `listing-buyability`, `listing-compliance` and `listing-issues`. All six appear on the Claude marketplace page of Amazon Selling Partner, the beta plugin for Amazon Seller Central accounts.